**Billing for Claude subscriptions bought on a phone**

Marisol, a wedding photographer, signed up for Claude Pro on her iPhone during a shoot. Her card has since expired, and she wants to swap it and collect receipts for her bookkeeper.

Where she does this depends on where she bought the plan. A subscription started through Claude for iOS is paid through the Apple App Store, and one started through Claude for Android is paid through Google Play. In both cases the payment method and the receipts are managed in the app store account, so Marisol updates her card and finds her receipts in her Apple App Store account.

Her assistant bought Claude Max on the web, so his route differs. For Pro, Max, and Ultra subscriptions purchased on the web, cards and invoices are managed in Claude under Settings > Billing.